**Telling progress notes apart from reasoning by text alone**

To show users Claude's notes before tool calls, a Claude API client needs a way to pick them out from reasoning blocks. One setting gives a simple rule on supported models such as `claude-fable-5-1`: any `thinking` block containing text is a progress update. That setting is the thinking option `display: "updates"`, sent with the beta `thinking-display-updates-2026-08-18`. Leaving out the beta produces a 400 `invalid_request_error`, identical to the response for an unrecognized `display` value.